A component, in the UI State and Components Specification of the email-agent demo in anthropics/claude-agent-sdk-demos, is a frontend React component defined as a TypeScript/React file. It declares which UI state (persistent, structured application data) it depends on and specifies how that state is rendered. A component can also include interactive elements that trigger actions.